Each of the Enterprise Frontier Safeguards (EFS, in beta) data categories treats prompt and response text differently. Sealed Safety Data contains prompts and responses, along with model reasoning, encrypted in Anthropic's format. Transcripts contain prompts and responses in a form your team can read. Safety Correspondence, which covers Safety Cases, Safety Notices, and your Safety Case Responses, never contains prompts or responses at all.